**Why an implausible OEE figure sinks a production report**

A supervisor who finds an OEE of 91% on a bad week stops reading the report. Operations staff know the usual range of OEE (availability × performance × quality) by heart: 60–70% counts as normal and 85% as world-class. A wrong OEE therefore costs the entire report its credibility. These benchmarks and this warning come from `reference/oee.md`, the OEE reference of the `daily-production-report` skill in Claude for Manufacturing, a plugin from Anthropic.